**Q: Am I right that in the privacy-legal plugin's default PIA, the overall risk rating is left to a reviewer to decide?**

Yes. In the default Privacy Impact Assessment template of the pia-generation skill, from Anthropic's claude-for-legal repository, the overall risk line in the executive summary is marked for the reviewer to set:

```markdown
**Overall risk:** [Reviewer to set: 🟢 Low / 🟡 Medium / 🟠 High / 🔴 Very high]
```

The four choices are Low, Medium, High and Very high. The summary text above that line is short by design: the template calls for two sentences covering what the feature is and whether it's okay. Its sample describes a feature that collects location data, uses consent as lawful basis and has two recommended mitigations with no blockers identified.